**What counts as an edit to a reminder**

An edit, under preserved thinking on the Claude API, is a change to content already sent, and it invalidates the thinking blocks that follow. For a reminder, three operations qualify: rewording a sent copy, rebuilding it from current state, and deleting it. The rule extends to all mid-conversation `role: "system"` messages, which are saved with the transcript and replayed, in sub-agent transcripts as well as the main one. It holds on Claude Fable 5.2 and 5.1, Claude Mythos 5.2 and 5.1, Opus 5.5+, Sonnet 5.5+ and Claude Haiku 5.5.